**Do I have to plan out cache breakpoints before prompt caching helps at all?** *I'm a backend dev. Our Claude API service resends an unchanged system prompt and tool list, billed in full every request, and breakpoint placement looks fiddly.*

No planning is needed to begin. Repeated billing for an unchanging system prompt and tool definitions is the case prompt caching addresses, and automatic caching is where to start. An explicit breakpoint, a marker you place at the end of the content to be cached, is a later refinement.

Check one thing: whether anything that varies per request, such as the current time or an order number, sits above the breakpoint. Dynamic content there spoils the cache. Move it out of the system prompt and into the user turn.